Two artifacts made on the same October day ended up with very different lifespans, as Kevin Martin recounts in "How the Claude Code team uses Artifacts" (December 16, 2026). One, a meeting brief Claude produced to help prepare for a project's first phase, went unopened after the meeting. The other, which recorded the Claude Code team's goals, milestones, owners and rules, was still being updated and consulted as the team's living source of truth. That second artifact was the "Project Tracker."